**Where do I see whether my SDK is ready for the next MCP spec release?**

Check the public readiness summary. SEP-3398, the Model Context Protocol (MCP) process proposal accepted on 2026-10-14, makes the release managers, the primary and secondary who coordinate each release cycle, responsible for maintaining it. The summary lists SDK versions, conformance results, gaps, owners, and expected resolution dates, so you can see what is still missing, who owns it, and when a fix is expected. SDK maintainers provide their conformance results and outstanding blockers to the release managers. The SDK readiness summary is also among the materials published on release day.